**Is a `fallbacks` list validated as a chain?**

*My understanding is that each model in `fallbacks` has to be an allowed fallback of the one before it. So with Claude Opus 5.6, the second entry depends on the first?*

That isn't how the Claude API checks it. Each entry is compared with the permitted fallback models of the model you requested, and the preceding entry plays no part. For Claude Opus 5.6, that means every entry must be one of `claude-opus-5-5`, `claude-opus-5` or `claude-opus-4-8`, whatever comes earlier in the list. Access matters as well: a model you can't access is treated as not permitted, even when it's among the requested model's permitted fallbacks.